A logistics company is expanding into a new territory and merging two old ones. Ingrid, its systems administrator, needs the geographic groupings in the company's Zoom support setup to match, and she prefers to script the change.

The Zoom Contact Center API manages regions through five operations across two paths, as listed in the Zoom plugin of anthropics/knowledge-work-plugins:

```
GET    /contact_center/regions             ListRegions
POST   /contact_center/regions             CreateARegion
GET    /contact_center/regions/{regionId}  GetARegion
PATCH  /contact_center/regions/{regionId}  UpdateARegion
DELETE /contact_center/regions/{regionId}  DeleteARegion
```

The path without an ID lists regions and creates one. The path with `{regionId}` reads, updates or deletes a single region. Ingrid adds the new territory with `CreateARegion`, edits the region she is keeping with `UpdateARegion`, and removes the redundant one with `DeleteARegion`. The base URL for every call is `https://api.zoom.us/v2`.